**Q: I thought Disconnect deleted a Claude connector, but its page is still there with a Connect button. How do I get rid of it completely? And what about taking one away for our whole company?**

**Disconnect** only signs Claude out of the service. To take the connector off your account, open its page from claude.ai/customize/connectors/yours, open the three-dot menu, and select **Remove**. Removing it for a whole organization is a separate action. On Team and Enterprise plans, an Owner removes a connector for the organization from **Organization settings > Connectors**, so ask an Owner if you don't hold that role.